**Q: I'm new to Claude Tag and keep seeing the word "Bundle" in the API. Is it just a saved prompt with a name on it?**

No, it is about access. A Claude Tag Bundle is a named set of access that Claude can use in a Slack channel or a Slack workspace. That set covers five kinds of things: connectors, Plugins, repositories, credentials, and domains. In the beta Claude Tag organization API, part of the Claude API, a Bundle is represented by the `BetaClaudeTagBundle` object.

The prompt idea is partly right, because a Bundle can also carry `instructions` for Claude, which are added to the instructions of every session that can use the Bundle. It has a `display_name` and a `description` as well.